PHI stands for protected health information, and it is excluded from Enterprise Frontier Safeguards (EFS) on Amazon Bedrock, which is offered in beta. Any traffic that includes PHI has to stay off EFS. A Business Associate Agreement (BAA) between the organization and its cloud provider makes no difference here, because the rule applies in the same way with or without that agreement in place.